# Questions and answers: device, app and screen details for iOS Simulator actions

Claude Code v2.1.213 or later exports the OpenTelemetry event `claude_code.host.mobile_simulator.action` when Claude Desktop's built-in iOS Simulator tools handle an action.

**Which simulator did a call target?**
Read `sdk_host.device_id`. For a simulator this can be its unique device identifier (UDID) in uppercase, and `sdk_host.device_id_kind` labels the identifier type, for example `"udid"`. Expect no `sdk_host.device_id` on certain actions such as `build`, or when Claude Desktop couldn't find a device.

**Did the call name that device?**
`sdk_host.device_specified` is `"true"` for a call that named its target and `"false"` for any other.

**Which app was started?**
`launch` calls add `sdk_host.bundle_id` with the app's bundle identifier. The value `"invalid"` means that the identifier failed validation.

**What is recorded about input?**
A `button` call adds `sdk_host.button_name` for the hardware button, such as `"HOME"`. A `text` call adds `sdk_host.text_length`, the length of the text that it asked to type. Gestures made with `touch_path` or `touch2_path` add `sdk_host.point_count`, which counts the gesture samples.

**Could Claude see the screen's contents afterward?**
Some calls that request a screen read after the action carry `sdk_host.screen_read`. It indicates whether Claude obtained the accessibility tree, which lists the elements and text on the screen.

| Claude got the tree | Claude didn't get the tree |
| - | - |
| `"agreed"`, `"changing"`, `"spinner"`, `"unchanged"` | `"failed"`, `"stopped"`, `"two_screens"` |

**Is the tree stored in the event?**
No. Only the outcome of the read is recorded.